**Q: We run an application allowlist on our Macs and Linux workstations. Claude Desktop and ssh are both approved already, so I assume SSH remote sessions need nothing more?**

A: One more program needs approval. With Claude Desktop 4.16336.0 or later on macOS and Linux, `ssh` shows its prompts through a sign-in helper, a small program that ships inside the app. Your allowlist must let both Claude Desktop and `ssh` start that helper. Its location depends on the platform:

* On macOS, allow `Claude.app/Contents/Helpers/claude-ssh-askpass`.
* On Linux, allow `claude-ssh-askpass` in the `resources` folder of the app's installation.

Approving only the main app and `ssh` leaves the helper blocked, and the app then can't ask users to trust a host key that isn't on record.